Sofia coaches a robotics club and is writing a Windows app for remote competitions. Most participants just need to appear on screen, but one camera feed has to be handed to her own image-analysis code as pixel data.

The Zoom Video SDK for Windows gives two routes to a participant's video, both on `IZoomVideoSDKUser`, the object that represents a participant. As the Windows API reference in the Zoom plugin for Claude describes them, `GetVideoCanvas()` returns an `IZoomVideoSDKCanvas*` for video that the SDK renders, and `GetVideoPipe()` returns an `IZoomVideoSDKRawDataPipe*` for raw YUV frames. Shared content has the same pair: `GetShareCanvas()` for the SDK-rendered share and `GetSharePipe()` for raw share frames.

```cpp
IZoomVideoSDKCanvas* canvas = user->GetVideoCanvas();
IZoomVideoSDKRawDataPipe* pipe = user->GetVideoPipe();
IZoomVideoSDKCanvas* shareCanvas = user->GetShareCanvas();
IZoomVideoSDKRawDataPipe* sharePipe = user->GetSharePipe();
```

Sofia takes the canvas for ordinary participants and the pipe for the feed she analyzes.